When your server answers a Claude Managed Agents (beta) webhook with a 500 error, Anthropic tries that event again after a randomized, growing pause of 5 to 120 seconds. This is jittered exponential backoff. A second failure leads to one more try, and the third attempt is the last for that event on that endpoint. You can recognize the repeats because `event.id` stays the same from one attempt to the next. No repeat follows a response that auto-disables the endpoint, so a redirect ends delivery of the event on the first attempt.